**Q: My provisioning tool should offer a menu of rate limit groups an admin can cap for a Claude workspace. The workspace list call only returns the ones already capped. How do I fill in the rest?**

Add `include_inherited=true` to the Rate Limits API's workspace list request. By default that endpoint shows only groups with an override, meaning a limit stored on the workspace. With the flag, it returns the groups you can set limits for, including those with no override yet, and each entry carries the `rate_limit_id` that the update request needs. In Python:

```python
import anthropic

client = anthropic.Anthropic()

for entry in client.organization.workspaces.rate_limits.list(
    "wrkspc_01JwQvzr7rXLA5AGx3HKfFUJ",
    include_inherited=True,
):
    print(entry.rate_limit_id, entry.group.type, entry.models)
```

The IDs differ among organizations, so run it in each one.